A junior front-end developer at a museum is told to put a virtual gallery talk, run as a Zoom meeting, inside the exhibitions page. She has an empty JavaScript file open and doesn't know the first lines to type.

The example in the Zoom plugin's "Custom Meeting UI (Web)" guide (anthropics/knowledge-work-plugins) begins with these two statements:

```javascript
import ZoomMtgEmbedded from '@zoom/meetingsdk/embedded';

const client = ZoomMtgEmbedded.createClient();
```

The import loads Zoom Meeting SDK Component View, the option for rendering a real Zoom meeting inside a page's own layout, from `@zoom/meetingsdk/embedded` under the name `ZoomMtgEmbedded`. The call to `createClient()` returns the client object on which `init` and `join` are later called. The guide's flow asks for one client instance in the browser, and its example creates that instance at the top of the module, outside the join function.